**How to add a JWT bearer credential with a custom token lifetime**

With an `oauth2_jwt_bearer` credential, Claude Tag signs a JSON Web Token (JWT) with RS256, exchanges it for an access token, and adds that token in the `Authorization` header. These steps use the Python SDK and the Claude Tag API, which is in beta for Claude Enterprise organizations only.

1. **Choose the lifetime.** `jwt_lifetime_seconds` is an optional integer that defaults to 300. Its range is 1 to 3,600, so one hour is the ceiling. A value such as 7,200 or 0 returns `400` without an error code.
2. **Measure the strings.** `token_endpoint`, `issuer`, `audience`, `subject` and `scope` hold at most 4,096 bytes apiece. An oversized one fails in the same way, with `400` and no code.
3. **Check which claims the service needs.** The fields map to `iss`, `aud`, `sub` and `scope`. Extra JWT claims aren't a setting that the API has, and neither is another port or a limit on HTTP methods. A credential with any of these is read-only to the API and is maintained in claude.ai.
4. **Send the request.**

```python
from pathlib import Path

import anthropic

client = anthropic.Anthropic()

credential = client.beta.organization.claude_tag.bundles.credentials.create(
    "capp_011CZkZjLP1cWxj5EtMmdgbq",
    display_name="Order system",
    allowed_hosts=["orders.example.com"],
    auth={
        "type": "oauth2_jwt_bearer",
        "private_key": Path("private-key.pem").read_text(),
        "token_endpoint": "https://login.example.com/oauth2/token",
        "issuer": "orders-client",
        "audience": "https://login.example.com",
        "jwt_lifetime_seconds": 900,
    },
)

print(credential.id)
```

The first argument is the ID of the Bundle that holds the credential. The value 900 makes the JWT valid for 15 minutes.